**Design note: subagents and workflows for a research agent**

The agent is built on Claude Managed Agents (beta, header `managed-agents-2026-04-01`) with `multiagent` set to type `multiagent_20261001`. Two members of that configuration let it delegate work.

*Subagents.* With `subagents` enabled, the agent can spawn session threads. A thread runs either a predefined agent, meaning a saved agent named in `predefined_agents`, or an inline agent, which the agent defines at the moment it spawns the thread. Inline agents are not saved.

*Workflows.* With `workflows` enabled, the agent can start workflow runs. Each run follows a plan, which is a program written by the agent. A plan draws on the same two kinds of agent: saved ones from its `predefined_agents` list and unsaved inline ones that the plan defines.

*Decision.* Session threads should run only the saved searcher agent, while plans may define their own helpers. We therefore disable `inline_agents` under `subagents` and leave it at its default, enabled, under `workflows`. Disabling it obliges the matching `predefined_agents` list to name at least one agent.

```json
{
  "type": "multiagent_20261001",
  "subagents": {
    "type": "enabled",
    "inline_agents": {"type": "disabled"},
    "predefined_agents": ["<searcher-agent-id>"]
  },
  "workflows": {
    "type": "enabled",
    "predefined_agents": ["<searcher-agent-id>"]
  }
}
```

*Why the searcher appears twice.* `subagents.predefined_agents` and `workflows.predefined_agents` are separate lists, and putting an agent in one does not add it to the other. Each holds up to 20 agents. Both default to null, and null has the same meaning as an empty list: no predefined agents.